**What are "voided attempts" in Anthropic's subagent coding results, and do they skew the 4.2-point gap?**

An attempt was voided when the evaluation could not confirm that its safety checks saw every step, and voided attempts counted as failures. They fell only on configurations where Claude Opus 5.5 used Claude Haiku 5.5 subagents on Claude Managed Agents: 72 of 2,010 attempts with the delegation prompt, 57 of them in one run. With safety-stopped and voided attempts left out on both sides, the prompted configuration passed 1.7 percentage points fewer than Claude Opus 5.5 alone at `medium` effort (interval 4.4 fewer to 1.1 more), instead of 4.2 fewer. Part of the measured loss on the 134 tasks, but not all of it, came from the evaluation's own rules.